Popups Design & Copy - Automations.app does more than produce popup design and popup copy. According to its Claude marketplace listing, the plugin also helps with planning, and it covers three areas there: targeting for the popups, accessibility checks, and A/B tests.